The model picker, in every product covered by Claude Enterprise model access settings, shows only the models that the member has access to. The effort menu works similarly: effort levels (amounts of computation per response) above the organization's cap or above a role's cap don't appear in it. Availability also depends on the product. Each product supports a different set of models, so a model that is enabled shows up only in the products that support it.